Starting with the simplest solution is the Claude Code team's advice to anyone automating agent work, since many tasks can be done without elaborate repetition and the patterns are meant for selective use. When repetition is warranted, four questions separate the options: what sets the work off, what ends it, which Claude Code primitive carries it, and which kind of task it suits. The thing being classified, agents cycling through work until a stop condition is met, is what the team calls a loop.